**Q: Our PHP job runs a Claude Managed Agents session overnight with nobody watching. Can I hardcode `'allow'` for every paused tool call so it finishes? Or does the SDK have an approval helper?**

Don't allow everything. For an unattended run, answer `deny` to paused calls. The decision logic is yours to write: a function such as `approve($event)` that asks a person or applies a rule you define. Its result selects what goes in the confirmation, which you pass in `events:` to the beta method `$client->beta->sessions->events->send()`.

```php
use Anthropic\Beta\Sessions\Events\ManagedAgentsUserToolConfirmationEventParams;

function approve($event): bool
{
    return false; // unattended run: deny
}

$confirmation = ManagedAgentsUserToolConfirmationEventParams::with(
    result: approve($event) ? 'allow' : 'deny',
    toolUseID: $event->id,
);
```

`$event` is the paused tool-use event, the one whose `evaluatedPermission` is `ask`.